A key created in the AWS Console for Claude Platform on AWS is tied to one region: it works there and nowhere else. Anyone who authenticates the `ant` CLI with such a key, as an alternative to signing with AWS credentials, must therefore configure the matching region. There are two ways to hand the key over. One is standard input together with `--aws-api-key-stdin`, and the other is the environment variable `ANTHROPIC_AWS_API_KEY`.